A consultant reviewing an open-source library that her client depends on is partway through mapping its pre-login code when a serious-looking bug appears. She wants to know who tells the maintainers, and when.

She does. The Early Reachability Audit, stage 2 of the attack-surface-analysis skill in the Claude Security plugin for Claude Code, tells Claude that when it finds a likely vulnerability mid-audit it must flag it immediately, treat the details as sensitive, and leave all reporting to the user, coordinated disclosure included. The audit also tells Claude to stop if it is about to contact upstream, file a report or publish anything externally, because the user does this. Vulnerability reports, public patches and maintainer contact belong to the user. This stage is not a bug hunt; vulnerabilities found along the way are a byproduct, and the consultant decides what happens with this one.